Adaptive mode, selected in a Claude Messages API request with `thinking: {"type": "adaptive"}`, hands two decisions to the model: whether a request calls for thinking, and how much thinking it gets. Thinking can help with very hard tasks. On a model such as Claude Opus 5.6 (`claude-opus-5-6`), a request that doesn't need thinking can be answered with none, and the response's `content` array then contains no `thinking` block. Application code should not assume the block is present and should pick blocks by their `type`.